**We set per-user limits for everyone, but Claude in our Slack channels keeps spending. Why isn't it capped?**

Claude Tag, which is Claude in Slack and is in beta, bills channel work differently on Claude Enterprise. Work it does in channels is charged to the organization's usage balance, not to individual seats, so per-user limits and group limits don't cap it.

To control that spend, set the Claude Tag spend limit at claude.ai/admin-settings/usage/claude-tag. You can add optional per-channel limits on the same page.

Direct messages are the exception: a DM with Claude Tag bills to the seat of the person who sent it. Claude Tag usage also appears as its own product in Analytics, the spend export, and the Analytics API.